`credentials.create` in the Python SDK adds a `bearer` credential to a Claude Tag Bundle when `auth` has `"type": "bearer"` and a list of headers. Each header's `value` must be complete, including any scheme such as `Bearer`. The call belongs to the Claude Tag API, in beta for Claude Enterprise organizations only.

```python
import os
import anthropic

client = anthropic.Anthropic()
secret = os.environ["BILLING_API_KEY"]

credential = client.beta.organization.claude_tag.bundles.credentials.create(
    "capp_011CZkZjLP1cWxj5EtMmdgbq",
    display_name="Billing API",
    allowed_hosts=["billing.example.com"],
    auth={
        "type": "bearer",
        "headers": [{"name": "Authorization", "value": f"Bearer {secret}"}],
    },
)
print(credential.id)
```